Claude Opus 4.6, Claude Sonnet 4.6 and Claude Haiku 4.5 still take `temperature`, `top_p` and `top_k` when a request uses API version `2023-06-01`. Claude Opus 4.5 does too, until it retires on 2027-01-22. Older models that Amazon Bedrock and Google Cloud Vertex AI continue to serve also accept the three sampling parameters, and each of those platforms sets its own retirement schedule. None of this applies to API version `2026-10-21`, which rejects the parameters on every model.